**Sent my tool results back during programmatic tool calling and still no code execution result. Did I build the follow-up wrong?**

Possibly not. With programmatic tool calling on the Claude API, code running in the `code_execution` tool calls your client tools and pauses for their results. The `code_execution` block's own result block arrives only after that code completes, and finishing can take more than one round of tool results.

Check two things in each follow-up. The user message should be the same as for a deferred server tool: nothing but `tool_result` blocks, one for every `tool_use` block in the response. The request must also pass back the `id` from the response's `container` field.